**Label report for a screenshot or a plain text upload (Inference hooks)**

When a member uploads an image or a text file, Anthropic doesn't look for Microsoft Purview labels, because it doesn't read them from files of those kinds. The file frame that your AI security server receives through Inference hooks still includes `sensitivity_labels`, since that object is always present. Its `type` in this case is `not_applicable`, with no `reason` alongside it. File frames belong to file checks, a beta part of Inference hooks for Claude Enterprise organizations.

```json
"sensitivity_labels": { "type": "not_applicable" }
```